Infinite conversation length was the goal Anthropic gave for a feature that compacted conversations automatically in Claude Code, its terminal coding tool. Users could switch the behavior on or off through /config. The feature, automatic conversation compaction, was part of release 0.2.47, and the changelog records it as "Automatic conversation compaction for infinite conversation length (toggle with /config)".